You published a skill in Claude, your organization has no review requirement, and colleagues still can't find it in the library. On Team and Enterprise plans, publishing without review makes the skill installable by everyone in the organization, so a short gap may have a specific cause. A skill is kept out of the listing for others until it clears a scan, usually within a few minutes, if the organization has turned on security scanning.